The execution feasibility check in the portfolio-rebalance-review skill (Claude for Financial Advisors) covers mutual funds and less-liquid ETFs. For a mutual fund, Claude flags that the order is subject to the fund's minimum and its daily NAV (net asset value) cutoff, and tells the advisor to confirm both with the custodian or fund company. Claude doesn't assume a number for either. For less-liquid ETFs, namely international, high-yield and muni funds, the flag is that the premium or discount to NAV should be checked at the time of trade.